**Q: Where do the API routes live in the commerce-agents entertainment example? I'm trying to find the waitlist and pacing endpoints.**

They are split across two files in `examples/entertainment/` of anthropics/commerce-agents. The waitlist routes are in `api/main.py`, which also defines the routes for holds, the wallet, transfers and demo returns. That file is also where notices from the ticketing engine get passed along, reaching the agent as app events. Pacing sits in `api/merchant.py`, which serves the `/pacing` read and the upcoming shows listed on the overview. Both belong to the single FastAPI process that the ACME Tickets demo runs on port 8003.